For the three months of a colleague's parental leave, a developer at a farmers-market directory covered invoices and held the organization billing role on Claude Platform. During that time he got used to opening all six workspaces, the divisions that hold the company's separate projects. The leave is over, he is a developer again, and only the vendor-profile workspace still opens.

That is how role changes work. A promotion to organization admin or billing grants automatic access to all workspaces. A demotion from either role to user or developer takes away access everywhere except the workspaces where a role was manually assigned to the person. He had been given a role by hand in the vendor-profile workspace alone, so that one stayed.

If he still needs two of the others, he must be added to each manually, with a role such as Workspace Developer or Workspace User.